Custom visuals in Claude take different forms depending on the request. "Show me how this process works" can produce a flowchart. Uploading a CSV and asking "What does the data show?" can produce an interactive chart. "Help me decide between two different options" can yield a side-by-side comparison, and "Visualize this system or concept" can yield a diagram alongside Claude's explanation. These visuals render inline in the response. The feature is in beta on web and desktop, in chat and Cowork.